**Status updates from recorded sessions**

Only on an explicit request from the user should the Cognee Memory plugin for Claude Code produce a standup, according to the component's own description. When asked, it assembles a per-project status update from recorded coding-agent sessions, covering the prompts, the tool calls, the files edited and the work left open. The component responsible is `cognee-standup`.